**Q: The Analytics page in our Claude for Government tenant portal looks different. I see only one table, and picking organizations seems to do nothing. What happened?**

Claude for Government release 2026.12.16.1 reworked the tenant portal's **Analytics** page in three ways. First, the page changed to show one table at a time, which you choose under **Group by**. Second, it gained usage and estimated spend by member and by day, for ranges of up to 31 days. Third, the organization selector began taking effect when you click **Apply**, which explains why your picks appear to do nothing until then. The selector also stopped selecting all of a billing account's organizations in one step.